"What will we spend this month at the current rate?" and "What's our cost per active user?" are questions that an Enterprise plan organization can put to Claude directly. So are "Break down spend by model," "Compare spend on Claude vs Claude Code," and "Show me daily spend for the last 30 days." Adoption questions work too, including daily, weekly, and monthly active users, week-over-week changes in key metrics, and the direction of stickiness. The place to ask them is analytics chat, a tab under Analytics.